Getting product managers and designers to contribute to production code is "the holy grail for almost everyone," according to Dominic Elm of StackBlitz, who named their real integration into the development lifecycle as the company's goal. The route he described is a prototype that an engineer ships almost unchanged, needing only to connect business logic to its components. Such prototypes are what StackBlitz intends its vibe coding tool, Bolt, to generate.